Base44 integrated Claude via API in just a few hours and immediately slotted it into its multi-model pipeline, according to Anthropic's case study. When a user of the app-building platform enters a prompt, the system routes the request to Claude for initial app scaffolding (the app's starting structure), UI design and code generation. The pipeline is multi-model because Base44 offers more than one AI model.